In the Claude Security plugin's configuration interaction audit, a candidate disabling combination is any assignment of option values under which enforcement does not run or runs vacuously, meaning the check executes but is made trivially true. Two groups are screened out: assignments that involve a self-describing disable switch for the feature, and combinations whose joint effect is known because it is rejected, warned about or documented. For each candidate that survives, Claude computes the minimal disabling set.